Update Session, the beta Claude Managed Agents endpoint on Amazon Bedrock, can be called from curl with AWS Signature Version 4 (SigV4) signing. This request sets the title of the session `$SESSION_ID` to "Claim 2291". It sends the `anthropic-version` and `anthropic-beta` headers, signs with the access key pair, and passes the session token in `x-amz-security-token`.

```bash
curl https://bedrock.$AWS_REGION.amazonaws.com/anthropic/v1/sessions/$SESSION_ID \
    -H 'Content-Type: application/json' \
    -H 'anthropic-version: 2026-10-21' \
    -H 'anthropic-beta: managed-agents-2026-04-01' \
    --aws-sigv4 "aws:amz:$AWS_REGION:bedrock" \
    --user "$AWS_ACCESS_KEY_ID:$AWS_SECRET_ACCESS_KEY" \
    -H "x-amz-security-token: $AWS_SESSION_TOKEN" \
    -d '{"title": "Claim 2291"}'
```